Claude Haiku 5.5 starts at $0.10 per million input tokens and $0.50 per million output tokens; the price is quoted as "from" those amounts. Claude Mythos 5, which requires organization verification, costs $10 and $50. The two models share a 1M context window and 128K max output. Claude Haiku 5.5 has adaptive thinking, a Claude API default effort of `medium`, and a reliable knowledge cutoff of Jun 2026.